Asana's V2 MCP server does not support Dynamic Client Registration. As the Asana plugin's `/asana-setup` command in anthropics/claude-plugins-official explains, the consequence is that anyone connecting Claude Code to this server has to bring their own client_id and client_secret. The user obtains that pair by creating an OAuth app in the Asana developer console. The plugin's README adds that, without Dynamic Client Registration, V2 offers no zero-config connect.